**Our retention policy cleared out some old Claude content. Anthropic must keep a copy that the Compliance API can reach, right?**

The Compliance API cannot bring it back. Content removed by your organization's retention policy is not recoverable through it, and three other kinds of deletion work the same way: content hard-deleted through the Compliance API, chat content that a user deleted in claude.ai, and deleted remote sessions (sessions that ran in the cloud). The API retrieves content that is still retained. For anything you need to keep, run the export before the deletion happens, whichever of those routes would remove it.